**Q: New to design patents here. Some parts of the figures are drawn with dashes. Does that matter when I run the ip-legal infringement triage?**

It matters a good deal. Design patents use solid lines for the features being claimed and broken lines for unclaimed environmental context. The `infringement-triage` skill in the ip-legal plugin of Anthropic's claude-for-legal repository has Claude flag where the alleged copying sits: in claimed (solid-line) territory or in unclaimed (broken-line) territory. When the skill asks for the patent drawings, it specifies all figures, including any broken-line disclaimers. Supply the complete set along with photos of the accused product from comparable angles. The skill raises the solid-versus-broken question as a flag, and it does not assess infringement itself.